**Scopes for the contents of a Zoom playlist**

Putting videos into a playlist in Zoom Video Management uses the granular OAuth scope `video_mgmt:write:playlist_videos`, also listed as `video_mgmt:write:playlist_videos:admin`. Deleting a playlist's videos uses `video_mgmt:delete:playlist_videos`, and seeing which videos it holds uses `video_mgmt:read:list_playlist_videos`; both have `:admin` variants too. These scopes belong to the endpoints Add playlist videos, Delete playlist videos and List playlist videos, as recorded in `granular-scopes.md` of the Zoom plugin's oauth skill in the anthropics/knowledge-work-plugins repository.